Asking for "the newest version" by keyword does not work when downloading a plugin's `.zip` archive through the Claude Enterprise Plugins API: the value `latest` is refused there. A caller has to supply a concrete Plugin Version ID, recognizable by its `pluginver_` prefix, along with the Plugin's own ID, which is prefixed `plugin_`. These go into the `version` and `plugin_id` slots of the Download Plugin Version Archive path, `/v1/organizations/plugins/{plugin_id}/versions/{version}/content`.